**Prompt caching, batch processing and tool use with PDFs**

Prompt caching, batch processing and tool use can each be combined with PDF support on the Claude API, and each does a different job. Prompt caching improves performance when a document is analyzed repeatedly. Batch processing, through the Message Batches API, handles documents at high volume. Tool use lets Claude extract specific information from a document and use it as the input to a tool.